**Network blip cut my stream. The request used a JSON output format on a message thread. Normally I'd resend the continue request. Same here?**

Not here. Resending the same continue request is the general advice for a stream that drops before `message_stop` on Claude API message threads (beta). When the request uses a JSON output format or a strict tool, treat the dropped stream as you would output that doesn't match your schema:

1. Run none of the tool calls in that response.
2. Don't continue the thread.
3. Start a new thread with a create request that omits the response and ends with your last message.

The create request carries your conversation, `system`, and `tools`, plus `"thread": {"type": "create"}`.